The Claude Code Analytics API concentrates on a team's development workflow in Claude Code, helping an organization understand and optimize it through daily metrics such as sessions, commits, and tool acceptance. Two related Claude Platform APIs answer other questions. The Usage and Cost Analytics API tracks token usage and cost across the organization, and the Compliance API retrieves audit and activity data.